**`slackbot_version`, `system_prompt_addendum`, and `guest_policy` in a settings event**

`slackbot_version` is the Activity Feed's name for the Claude Tag setting `enabled`. It is listed in `updated_fields` on `ccr_agent_updated`, the event recorded when a setting changes on a Slack channel or workspace. In that same list, `system_prompt_addendum` stands for the `instructions` setting. `guest_policy` needs no translation, because the feed uses the setting's own name. The Claude Tag API is a beta feature available to Claude Enterprise organizations only.